A freight-quote service restarted in the middle of the night. All that survives of a long agent job is an identifier in a database row, `sesn_011CZxAbc123Def456`. The on-call developer wants to know what state the job is in and how much it has used.

That identifier is a session ID from Claude Managed Agents, where a session is one run of an agent. The TypeScript SDK looks a session up by ID with the beta method `client.beta.sessions.retrieve`, which returns its details, including `session.status` and `session.usage`:

```typescript
import Anthropic from "@anthropic-ai/sdk";

const client = new Anthropic();

const session = await client.beta.sessions.retrieve("sesn_011CZxAbc123Def456");
console.log(session.status, session.usage);
```

The stored ID is the only argument the call needs. If `session.status` reads `"terminated"`, for example, the service knows not to reconnect to that session's event stream.